**Worked example: a plant with no routing standards**

The OEE reference in the daily-production-report skill of Anthropic's Claude for Manufacturing plugin works through a hypothetical plant to show what a missing component does to OEE, which is availability times performance times quality.

This plant's availability is 0.78 and its quality is 0.96. Performance is (ideal cycle time × total count) / run time, and ideal cycle time has to come from the routing's standard time for the operation. The plant has no routing standards, so performance cannot be computed; the same holds where standards exist but are stale.

Filling the gap with 1.0 produces this line:

```
Availability 0.78 × Performance [unknown as 1.0] × Quality 0.96 = 75%
```

A 75% result reads as a decent day, yet it rests on a value that nobody measured. Had true performance been 0.71, OEE would have come to 53%.

The skill calls this the rule that matters most: Claude is told never to substitute 1.0 for a missing component, to report the components it has, and to say that the composite is unavailable. It is the plugin's shared `absent-is-not-zero.md` guidance applied to OEE. The skill's model wording for this plant is:

> "Availability 78%, quality 96%. Performance can't be computed — the routing standards for these parts aren't in the dataset, so there's no ideal cycle time to compare against. Composite OEE is unavailable until those land."

Once all three values exist, the skill still requires them to be shown separately and never as a lone composite, and it treats that as a done-when condition. A 62% OEE driven by availability is a maintenance problem, while 62% driven by quality calls a different meeting with different people. Should performance then exceed 100%, the skill has it reported as a finding about the standard, which is usually wrong in that case.